**What changes on the MCP server for split metadata?**

*I've updated our authorization server's metadata with tunnel hostnames for a Claude Enterprise MCP tunnel. Is there anything left on the MCP server itself?*

Yes, split metadata involves a second document. In the MCP server's `/.well-known/oauth-protected-resource`, set `authorization_servers` to the same tunnel hostname that you used for the authorization server:

```json
{
  "resource": "https://docs.abc123.tunnel.anthropic.com/mcp",
  "authorization_servers": ["https://auth.abc123.tunnel.anthropic.com"]
}
```

The entry must be the new `issuer` exactly. If that `issuer` has a path, such as `/realms/example`, include the path here too. In this excerpt, `docs` is the MCP server's route and `auth` is the authorization server's route.